Because AI regulation changes quickly, advice about it should come only after checking that the law relied on is current. Some provisions are also unsettled, being open to ongoing interpretation, delegated acts or pending rulemaking, and those need a flag. Citations to the regulatory text should be pinpoint references. Claude receives all of these directions from reg-gap-analysis, a skill within the ai-governance-legal plugin in Anthropic's anthropics/claude-for-legal repository.